A 400 on creating a spend-capped Claude Managed Agents session can come from the choice of model: the main agent, a roster agent in a multiagent setup, or the advisor uses a model lacking a list price. A related failure appears mid-run, when such a model enters the usage of an already capped session. Cap changes are then refused, and resuming requires dropping the cap. Both cases follow from the rule that unpriced models can't be used with a session budget.